`default_role` should be left unset in a self-hosted Claude Managed Agents deployment that is dedicated to a trust level and uses single sign-on. In such a deployment, roles go only to the callers allowed at that level. When several deployments use single sign-on, each also needs `audiences` entries that appear in no other deployment's list. Unique entries make a deployment refuse tokens that belong to the others.